**Testing 2026-07-28 MCP behavior against an HTTP server**

To exercise the 2026-07-28 behavior of the Model Context Protocol with the MCP Inspector, move the HTTP server off the `legacy` default and onto `modern` or `auto`. There are three places to do it: Server Settings, the `protocolEra` field in the catalog file (the Inspector's server list), or a flag at launch when the target is ad hoc.

```bash
mcp-inspector --server-url https://api.example.com/mcp --transport http \
  --protocol-era modern
```

The Inspector calls this setting the server's protocol era, and `--protocol-era` accepts `legacy`, `auto` or `modern`.